`org_hipaa_claude_code_cowork_restrictions_enabled` appears in the Compliance API activity feed (`GET /v1/compliance/activities`) when the HIPAA configuration was applied to Claude Code (local mode) and Cowork (local mode) for an organization. Its `reason` field explains why and takes one of three values. `"admin_opt_in"` means an administrator of the organization applied the configuration, `"enabled_by_anthropic"` means Anthropic applied it for the organization, and the remaining value is `"unspecified"`.